**Centralized Management is generally available now. Did that shrink what my current Admin API keys can reach?**

No. When Centralized Management left beta on December 8, 2026, existing Admin API keys kept their access. The rules apply to new keys, whose scope depends on where you create them:

- **admin.claude.com:** the key works across all organizations of the parent organization. This requires a parent that is enrolled in Centralized Management and includes a Claude Enterprise organization.
- **claude.ai or the Claude Console:** a new key covers one organization.

For a new script that has to touch every organization under the parent, create the key at admin.claude.com once both conditions are met.